Message Batch results are the per-request outcomes that the Claude API's Message Batches API produces after asynchronously processing a group of Messages API requests. They remain available for 29 days. The period is counted from the creation of the batch, so the clock starts at submission and not at the moment when processing ends.